Roughly nine times the cost separated an uninterrupted session from one that waited 6 minutes on every turn. On Claude Fable 5.2, Anthropic's 20-issue triage job went from $2.18 USD to $20.36 USD, passing $4.16 USD when a tenth of turns paused. Claude Fable 5.1 followed the same curve at $2.42, $4.50 (10% paused) and $22.89 USD. The setting that produced this climb was the plain 5-minute prompt cache on the Claude API, used without keep-alive requests to refresh it.